A production designer has seen reports where some exhibits print blurry, others lack a number and a few never say where the data came from. She wants one standard to check every exhibit against.

Task 4 of the initiating-coverage skill, in Anthropic's financial-services repository, requires consistent formatting across all charts and spells out five rules. Every chart has 300 DPI resolution, a professional color scheme, and clear labels, legends and titles. Each carries a figure number, as in "Figure 5 - Company Timeline", and a source citation at the bottom. The skill's football field sample code applies the title and citation rules this way:

```python
ax.set_title('Figure 32 - Valuation Football Field',
             fontsize=14, fontweight='bold', pad=20)
fig.text(0.12, 0.02, 'Source: [Firm] estimates',
         fontsize=9, style='italic', color='gray')
```